**403 from the MCP Inspector on the home page itself when I use a custom hostname. Why?**

The MCP Inspector checks the `Host` header against an allow-list ahead of every route, `GET /` included. It answers `403` unless the `Host` is one of these:

- `localhost` or a `*.localhost` name
- an IPv4 literal or a bracketed IPv6 literal
- the bind host
- the hostname of an `ALLOWED_ORIGINS` entry
- an entry of `MCP_INSPECTOR_ALLOWED_HOSTS`

The port is not compared. To permit your hostname, list it in `MCP_INSPECTOR_ALLOWED_HOSTS`. Don't do this for a tunnel's hostname, there or in `ALLOWED_ORIGINS`, because that would serve the page and its API token to anyone with the URL.